A JavaScript project that requires Node.js 24 will not get it from a plain `node` call in a fresh shell of a Claude Managed Agents (beta) cloud sandbox, because that command points to version 22 by default. Version 24 is already in the Anthropic-managed container, as are Bun, pnpm, Yarn, and npm. The agent changes version for the shell it is working in by sourcing the `use-node-24` script:

```bash
source use-node-24
node   # now Node.js 24 in this shell
```